Programmatic Tool Calling (PTC), the Claude API approach in which Claude's code calls tools from the code execution environment, was measured in a Claude Cookbook tutorial published on November 24, 2025. The tutorial ran a team expense analysis against a mock expense API with the model `claude-sonnet-4-6`. Traditional tool calling consumed 110,473 total tokens on the task. The PTC version consumed 15,919 total tokens, a reduction of 85.6%. These figures describe that one example workload.